The files on disk are new, but is the running container actually using them? A developer at a freight insurance broker, whose claims tools connect to Claude, has been guessing by sending test questions.

The proxy's log settles it. For a Claude Enterprise MCP tunnel on Docker Compose that is switching to a certificate authority (CA) that setup added, run this from the deployment directory after the `openssl verify` check of the stored certificate has printed `OK`:

```bash
docker compose logs --since 1h mcp-proxy
```

Repeat the command until `TLS certificate reloaded` appears. The time on that line matters: it must be later than the moment setup ran, so an earlier reload does not count.

Waiting has a limit of 2 minutes. If the line has not shown up by then, stop rerunning the command and create the proxy and tunnel client containers again instead.